`MessageStream`, imported from `anthropic.lib.streaming`, is the class that `client.messages.stream()` yields in the Anthropic Python SDK; its async counterpart is `AsyncMessageStream`. It does not inherit from `Stream`. In v1, an `isinstance(x, Stream)` check intended for message streams must be changed to test for `MessageStream`. Keep `Stream` only when the object is a raw `create(stream=True)` stream.

```python
from anthropic.lib.streaming import MessageStream

if isinstance(obj, MessageStream):
    ...
```